**Q: I keep seeing "AI Fluency Index" in Claude training material. What is it, and how much data is behind it?**

The AI Fluency Index is Anthropic's research effort to understand how people get better at working with Claude over time. Its early data came from Chat, and it was later extended to Claude Code and Claude Cowork. Across those three surfaces it covers over 50,000 conversations, measured against 11 behavioral AI fluency indicators. The early Chat data showed fluency developing along two tracks: some skills grow naturally with practice, and others require deliberate, repeated teaching. That finding shaped how Anthropic thinks about onboarding and in-product learning, and it gave organizations a starting point for building their own Claude training.